**Tabletop drill: a Cloud Storage bucket goes unwritable**

This drill is for teams that send Sealed Safety Data to Google Cloud Storage under Enterprise Frontier Safeguards (EFS), which is in beta. Sealed Safety Data is the encrypted copy of prompts, responses, and model reasoning. The facilitator reads each card aloud, and the group answers before seeing the notes.

**Card 1: "Anthropic's writes to the bucket are failing, but the application still gets responses."**
Notes: This is expected at first. Requests keep working for a grace period of up to 24 hours, and Anthropic might refuse them afterward. The group should tell the Anthropic account team now, without waiting for refusals.

**Card 2: "Someone says Anthropic will hold the data in its own storage until we're ready."**
Notes: Anthropic retries failed writes, but it doesn't reroute Sealed Safety Data to Anthropic-managed storage. Data that never reaches the bucket gets deleted.

**Card 3: "An engineer proposes moving the workspace off the failing bucket."**
Notes: Doing so puts the pending data at risk. Avoiding loss takes two things: restoring the bucket and keeping each workspace on it.

**Card 4: "The repair is scheduled for 60 hours after the first affected request."**
Notes: That's too late for that request. The bucket has to be restored within about 46 hours of the request, or the data can be lost. The clock runs from the request, not from when the team noticed.

**Card 5: "Four days have passed since that request, and the bucket is still down."**
Notes: Anthropic stops retrying by about 72 hours after the request and then deletes the data. Nobody can recover it.